**Is it true that NRI was among the first companies in Japan certified to resell Amazon Bedrock?**

Yes, by the account in NRI's Code w/ Claude 2026 session description, which says NRI became one of Japan's first certified Amazon Bedrock resellers. The wording is "one of" the first, so it does not claim that NRI was the sole first. The same description says NRI assessed whether Claude was suitable for enterprise use from the earliest stages. Both points are given as background to the evaluation-first approach that General Manager Yuki Kitamura shares in the session, "How NRI picks models with business-task benchmarks: A continuous eval loop for enterprise adoption."